Getting messages from Discord into Claude Code, and getting Claude's responses back out, takes a Discord bot and an MCP server that links the two. Messages arriving at the bot are passed along to Claude by the server, which gives Claude tools for replying, reacting and editing messages. Anthropic provides this link as the Discord plugin, a channel plugin kept under `/external_plugins` in its `claude-plugins-official` repository.